**`model_context_window_exceeded` right after tool activity**

`model_context_window_exceeded`, like `max_tokens` and `stop_sequence`, can end a Claude API response shortly after a tool call or result. On models that write progress updates (beta `thinking` blocks with notes between tool calls), such as Claude Sonnet 5.5, the last block can then be an update standing in for the unfinished work. No such block appears with Resumable Messages turned on. To continue, return the assistant message unchanged and append a `user` message holding a `tool_result` for each of its `tool_use` blocks.